**Briefing: Claude for Intune (announced October 5, 2026)**

On October 5, 2026, Anthropic posted an entry in the Claude changelog saying that Claude for Intune was now available. The release is meant for organizations that already manage iPhones and iPads with Microsoft Intune, and it lets them give employees a managed Claude app. The changelog files the entry under the Claude product, the Mobile surface, the IT and admins department and the Enterprise account type.

**What it is.** Claude for Intune is a separate Claude app for iPhone and iPad.

**How it is protected.** Two Microsoft controls apply to the app: Microsoft Entra Conditional Access and Intune app-protection policies. The organization's IT team is the group that uses them to protect Claude for Intune.

**Which devices it covers.** Device ownership does not limit these protections. The IT team can apply them to an iPhone or iPad that the company owns and to one that belongs to an employee, so the managed app can be offered on both company and personal devices.

**Who can use it.** Availability has two conditions. The organization must be on an Enterprise plan, and that plan must have SSO (single sign-on) set up for Claude. An Enterprise plan without SSO configured for Claude meets only the first of the two conditions.